Any system that handles patient data must first clear hospital IT and AI review boards, says Anthropic's case study on Carta Healthcare. Published research on bias and model alignment is what let Carta pass those rigorous reviews, in the account of its Vice President of Engineering and CISO. The same executive held that none of the other models offered in Amazon Bedrock matched the reasoning and understanding Carta found in Anthropic's models, of which it used Claude Haiku 3.5 and Claude Sonnet 4 for extraction. That executive is Andrew Crowder.